`send_message` takes a turn on a message thread, the Anthropic Ruby SDK's beta helper that keeps a conversation on the server. Each later call sends its message alone and continues from the previous reply. The system prompt is set with `system_` when the thread is created. For tool use, `thread.tool_runner` runs the tool loop over the same thread.

```ruby
thread = client.beta.messages.thread(
  model: "claude-sonnet-5-6",
  max_tokens: 1024,
  system_: "You are a concise travel guide."
)

reply = thread.send_message({role: :user, content: "Name one thing to see in Lisbon."})
puts reply.content.grep(Anthropic::Models::Beta::BetaTextBlock).first&.text

reply = thread.send_message({role: :user, content: "How do I get there from the airport?"})
```